**Q: For grouping content in a Zoom Team Chat card, I assume the child components go in an `items` array, the way buttons do. Correct?**

Not quite. The grouping component is `section`, and in the Zoom plugin's message card reference it nests its components in an array named `sections`, not `items`. It can also show an optional colored sidebar, which you set with a hex color value in `sidebar_color`.

```javascript
{
  "type": "section",
  "sidebar_color": "#3b82f6",      // Hex color
  "sections": [
    { "type": "message", "text": "Grouped content" }
  ]
}
```

Note the spelling: the `type` value is the singular `section`, and the nested array is the plural `sections`. The entry inside that array is an ordinary component with its own `type`, here a plain-text `message`.